A contractor joins a retail company that uses Claude Code through Amazon Bedrock. The cloud team hands him an Amazon Bedrock API key, and he can't tell where Claude Code expects to find it.

The place for it is the environment variable `AWS_BEARER_TOKEN_BEDROCK`, which holds an Amazon Bedrock API key for authentication. He can set it in his shell before launching Claude Code:

```bash
export AWS_BEARER_TOKEN_BEDROCK="<bedrock-api-key>"
claude
```

A variable set this way lasts for that terminal session. To have it in every session on macOS, Linux or WSL, he adds the `export` line to `~/.bashrc`, `~/.zshrc` or his shell's profile file. The other route is the `env` key of a `settings.json` file, which applies every time `claude` runs, however it was launched.